# The plugin cache move in Claude Code, and what its failure means

Installing a plugin in Claude Code ends with a move. Claude Code first downloads a fresh copy of the plugin's files, then moves that copy into the folder for that version inside the plugin cache, which lives under `~/.claude/plugins/cache`. The message `Could not move the new copy of this plugin version into <path>` reports that the move failed. The usual cause is another program using the folder during the install, and the file-system code, such as `ENOTEMPTY`, is given in parentheses.

The message also states what became of the copy installed earlier. `The previously installed copy was moved back` means your existing version remains installed. The phrases `had to be removed first`, `was not moved back` and `could not be moved back` each mean the version stays uninstalled until an install succeeds. When no such sentence appears, no earlier copy existed, so the version isn't installed yet.

Windows has its own wording for the case in which another program holds the installed copy itself. The message says that copy `could not be replaced` and that `It was not replaced and the new copy was discarded`. The version you had is still in place.

A `Left on disk` list may follow, naming set-aside folders inside the cache. Deleting them by hand is unnecessary, since a later install of that version or a plugin cache cleanup removes them.

The remedy is to close other Claude Code sessions, editors and terminals that are using the plugin's cache folder and then repeat the install. If the message tells you to check the plugin cache folder's permissions, restore your write permission on the folder it names and free disk space first.